**Design note: keeping a production-sourced Claude eval re-runnable**

No source of eval inputs is more faithful to a Claude application's real use than its production transcripts and logs, whether they are held in S3, Datadog, a database or behind a logging endpoint. Access today does not prove that the data is usable in practice, so two checks come before any sample is pulled:

- Will a retention policy force deletion of this data?
- Does it contain PII, meaning personally identifiable information, that cannot be stored in a repo?

These checks matter because an eval gets run again. If its inputs have to be deleted, the team cannot repeat it next quarter. An eval in that position is worse than a synthetic one that can be repeated, despite the higher fidelity of its inputs.

When the answer to either check is yes, three designs are available.

**Identifiers only.** The repo holds just an identifier per case. The runner, which is the script that feeds inputs to the app, fetches the real input at eval time, and nothing sensitive is ever written to disk.

**Owner-anonymized sample.** The person who owns the data pulls a sample and anonymizes it themselves.

**Synthetic rewrites.** Each real input is rewritten into a synthetic one with the same shape and difficulty, and the identifying content is replaced. The owner sees the rewrites before they are used.

If production data is unavailable or the owner is not comfortable using it, move to the next source in order of preference: bug reports and support tickets, then hand-written examples, and finally inputs synthesized from the codebase.